Running Claude Science (beta) in a Cowork task on your own computer, with a reduced set of features, is the fallback for Team and Enterprise organizations that choose not to turn on **Chat and Cowork unified**. Cloud Cowork tasks are excluded from this fallback. So are two kinds of organization: those with HIPAA compliance enabled, and those whose customer-managed encryption key applies to only some of their workspaces. For the best Claude Science experience, an organization turns **Chat and Cowork unified** on.